When a Slack workspace is disconnected from Claude Tag, a scope is removed, or a channel manager changes something, the event is kept as an admin change. An organization retrieves these records through the Compliance API, which reads the Claude organization's audit log. That log answers questions about how Claude Tag's setup was altered, and it is the wrong place to look for a history of tasks, which it does not hold.